**Authentication for Get Service Account Workspace Member**

The Claude API's beta Get Service Account Workspace Member endpoint, which reads a service account's membership in a workspace, requires an OAuth access token with the `org:admin` scope. There are two ways to obtain that token. One is to log in with the `ant` command:

```bash
ant auth login --scope org:admin
```

The other is a workload identity federation (WIF) rule. Admin API keys are not accepted by this endpoint, so an OAuth token from one of those two routes is the credential to send.